# Version Checklist: Why Two Claude Code Installations List Different Commands

When teammates run different Claude Code versions, a command can exist on one machine and be missing or behave differently on another. These version thresholds explain several such differences.

| Version | Command | What depends on it |
| :- | :- | :- |
| v2.1.212 | `/bug`, `/share` | Before this version, both were aliases of `/feedback`. |
| v2.1.229 | `/bug` in the VS Code extension | From this version, it opens the extension's own feedback dialog. |
| v2.1.232 | `/bug` during a response | Earlier versions queued the command until the turn finished. From this version, the dialog opens immediately. |
| v2.1.331 | `/claude-approvals` | This is the minimum version for the skill. |
| v2.1.345 | `/changelog` | This is the minimum version for the command. |

`/bug` is the command for reporting a bug or sharing a conversation, and `/share` is its alias.

A version number alone does not enable `/claude-approvals`. The skill, which edits, explains, or tunes a Claude Approvals policy file or classifier, also requires feature-flag fetching. If it is absent on v2.1.331 or later, check that condition.

One command is gone. `/buddy` has been removed. Through January 3, 2027 UTC, it hatched a virtual pet that sat beside the message box.

To research other differences, use `/changelog`, which lets you browse and search the release notes for each version. Either name works on v2.1.345 or later:

```
/changelog
/release-notes
```